Every Claude call from a film-subtitling service goes through a model gateway its platform team operates. An engineer there has heard that some setups pick up new models on their own, and he expects his agent server to do likewise with a model released after its version.

That automatic discovery belongs to the `anthropic` and `bedrock` providers of self-hosted Claude Managed Agents, which usually find the model in the provider's model list. His server has `inference.provider` set to `gateway`, the value for a model gateway that you run, and under that value every model has to appear in the `model_map` setting.

A model newer than the server's release gets no special handling here. He adds it to `model_map` exactly as he added the models already in use, then restarts the servers. For the newer model, `system.message` events are off by default.